**Who can rewrite approval rules for the whole organization**

Push access to one branch is enough to alter how pull requests get approved in the other repositories of a GitHub organization that uses shared Claude Approvals rules. Those rules are read from `.claude/approvals.yml` on the default branch of the config repository. To control who can change them, turn on protection for the default branch of that repository, `claude-config`.